**Four kinds of work for the bash tool**

Claude Platform's bash tool, which has Claude request shell commands that the developer's application executes, fits four areas of work:

- **Development workflows:** running build commands, tests and development tools.
- **System automation:** running scripts, managing files and automating tasks.
- **Data processing:** processing files, running analysis scripts and managing datasets.
- **Environment setup:** installing packages and configuring environments.

The current version of the tool is `bash_20250124`.